**Q: C# dev here, on an earlier Anthropic SDK for Claude on Amazon Bedrock (`bedrock-runtime`). I plan to call `MessageCreateParams.FromRawUnchecked()` with only `user_profile_id` and let it merge with my existing parameters. Will that work?**

It won't merge. In the C# SDK, `MessageCreateParams.FromRawUnchecked()` replaces the entire request body, so whatever you leave out of it is not sent. Build the raw body with every field of the request, such as `model`, `max_tokens` and `messages`, and put `user_profile_id` (the ID that attributes the request to an end customer) at the top level beside them. If you stream, keep `stream: true` in there as well, because the SDK builds the URL from `model` and that flag.

The earlier TypeScript SDK behaves the same way: its `body` option overwrites the whole body.